For each production day, the short Operations page in Anthropic's Claude for Manufacturing plugin draws on a Day roll-up, a Monday-to-Sunday Week roll-up and a Month-to-date roll-up, together with their partial marking. The morning-plant-pulse compute engine, `pulse_compute.py`, puts those roll-ups in `periods.json`, and it lists every value that they contain in a second file, `figures-short-page.csv`.